**Worked cost for short prompts**

Picture a day of short extraction requests totaling 10 million input tokens and 2 million output tokens. At $0.10 and $0.50 per million, the bill is $1 for input plus $1 for output. Those are Claude Haiku 5.5's rates while each prompt stays within 100,000 tokens. In the same tier, a million tokens costs $0.01 to read from the prompt cache, $0.125 for a 5-minute cache write, and $0.20 for a 1-hour cache write.